**Q: No "Inspect Element" when I right-click my Zoom App. Any other way in?**

Try remote debugging, which the Debugging Guide in the Zoom plugin for Claude (`zoom-apps-sdk` skill, Anthropic's knowledge-work-plugins repository) lists as the alternative. It has three steps:

1. Start Zoom with a remote debugging flag.
2. Open `chrome://inspect` in Chrome.
3. Find your app's WebView, meaning the embedded browser view that shows your app.

The guide does not name the flag itself. This route is also not guaranteed, because the guide notes that DevTools availability depends on the Zoom client version and settings, and that not all surfaces support it.